A marketing agency's tooling developer is drafting a notice for staff: soon Claude will work only from agency networks. Employees use many Claude apps, and she needs an accurate list of what stops working elsewhere.

The beta IP allowlist for a Claude Enterprise organization, a list of permitted IP ranges, removes organization access for users outside the list in these apps:

- Claude in a browser, the desktop apps, and the mobile apps
- Claude Code, when users sign in with their Claude account
- Claude in Chrome, the Office add-ins, Cowork, and Remote Tools

Connectors and artifacts inside those apps are covered as well, with one exception: artifacts that a user shared outside the organization. Three products fall outside the allowlist, namely Claude Design, Claude in Slack, and Claude Academy, so her notice should not describe them as restricted.